**Q: How can I tell whether the unified HIPAA configuration applies to my Claude Code cloud sessions?**

Look in the environment dialog. Open it for **Default** or another personal environment, meaning an Anthropic-hosted environment that belongs to you alone, and select **Network access**. The configuration is applied if the dialog shows this message:

```text
Your organization's policy sets which domains cloud sessions can reach.
```

When you see that text, an Owner has to allow any domain that your Claude Code cloud sessions can't reach, such as a package registry. Send the Owner the domain and the environment your sessions run in.